Tracking compliance requirements, getting ready for audits and keeping up regulatory readiness are the three jobs that one skill in Anthropic's Operations plugin asks Claude to help with. That skill is named `compliance-tracking`. It sits in the anthropics/knowledge-work-plugins repository on GitHub, inside the plugin's `operations` folder, at the path `operations/skills/compliance-tracking/SKILL.md`.